An education startup has created a separate workspace for its new tutoring project. Mei, who writes the company's setup scripts, wants that workspace included with the ones already attached to an existing telemetry destination.

The Claude API handles this with Add a Telemetry Destination Workspace, one of its beta organization endpoints. It adds one workspace to a destination's workspace list, using the POST method:

```
POST /v1/organizations/telemetry_destinations/{destination_id}/workspaces/{workspace_id}
```

Both identifiers go in the path. Mei fills `{destination_id}` with the telemetry destination whose list she is changing and `{workspace_id}` with the tutoring project's workspace. Each call names a single workspace, so if the startup later wants three more workspaces on the same list, her script sends three POST requests, each with a different `workspace_id`.